**Loading Claude Code plugin components from a non-default location**

When a Claude Code plugin keeps slash commands somewhere other than `commands/`, the manifest can point to that place. Doing so adds a location without removing the default one. With the manifest below, commands in `./custom-commands` load, and so do any in the default `commands/` directory. The `plugin-structure` skill of the plugin-dev plugin describes this as component path configuration, done in `.claude-plugin/plugin.json` through four fields: `commands`, `agents`, `hooks` and `mcpServers`.

```json
{
  "name": "plugin-name",
  "commands": "./custom-commands",
  "hooks": "./config/hooks.json",
  "mcpServers": "./.mcp.json"
}
```